Brands and third-party logistics providers (3PLs) that want Claude to work with their order data can add a marketplace connector made for that purpose. Its stated job is to "Search, analyze and act on orders, inventory and fulfillments," and it does this by opening an order management system (OMS) to Claude. That system, presented on its Claude marketplace page as the connected OMS for brands and 3PLs, is Pipe17, and the connector has the same name.